Amara writes onboarding notes for a data team. Everyone calls their Claude Code plugin "the review helper", and she is about to build a one-click link for VS Code users. She isn't sure whether to type the nickname, or whether pointing at the marketplace alone is enough.

Neither is right. In the Claude Code VS Code extension's `install-plugin` URL, the `plugin` query parameter is required, and its value is the plugin's name as it appears in its marketplace's listing. Amara looks up the listed name and uses that. For the `code-review` plugin in Anthropic's official marketplace, the link reads:

```text
vscode://anthropic.claude-code/install-plugin?plugin=code-review&marketplace=anthropics/claude-plugins-official
```

The other parameter, `marketplace`, can be dropped, in which case it falls back to `anthropics/claude-plugins-official`. The `plugin` parameter always has to be there.